Priya is an associate at an investment firm, and before a Monday call she wants to check which deals her team has looked at and what it has on file about a particular company. She would like to ask those questions in Claude, where she is already working.

Her firm keeps that information in Meridian, so the relevant option is Meridian AI, a plugin listed in the Claude marketplace. Its listing sums up the purpose in one line: "Query your deals, companies, documents, and more." To start, Priya opens the Meridian AI page at claude.com/marketplace/plugins/meridian-ai and selects "Add to Claude", which opens in a new tab. The plugin lets her query those deals, companies and documents from Claude.